People outside a company may need parts of its Claude Cowork plugin adapted to them, so a plugin meant for such sharing can avoid naming a product such as "Jira" and name the category "project tracker" instead. Two tilde characters flag the wording as something to customize, as in `create an issue in ~~project tracker`. Anthropic's create-cowork-plugin skill refers to these markers as `~~` placeholders.